`first_result` is the function in Anthropic's Python loop for async tools (Claude Messages API) that produces a call's immediate answer. For a slow tool it validates first and starts the work second:

```python
package = tool_input.get("package")
if not isinstance(package, str):
    return {"type": "tool_result", "tool_use_id": tool_use_id, "content": "Missing input: package", "status": "failed"}
running[tool_use_id] = executor.submit(run_tests, package)
return {"type": "tool_result", "tool_use_id": tool_use_id, "content": f"Started the tests of {package}. They are still running.", "status": "running"}
```

The failed result is final. A risky tool adds one more step ahead of `executor.submit`: checking its approval and its values against your own records.